**Decision guide: choosing an above-level science extension**

The `k12-lesson-differentiation` skill in Anthropic's k12-teacher-skills repository tiers a lesson for below, at and above grade-level students. Rule R7 of its science reference governs what Claude may give the above-level group.

**First, screen the idea.** An extension has to answer one question: "what new thinking does this require that the at-level student isn't already doing?" Reject the idea if it is more of the same investigation, a longer worksheet, or a notation swap only.

**Next, check the grade.** Two of the six qualifying types have grade conditions. Quantification is for grades 3+, and the societal/ethical dimension is for grades 6–12. The other four carry no stated grade condition.

**Then pick at least one type.**

- To have students design something, use *engineering application*: they design a solution using the science concept.
- To push them to generalize, use a *counter-phenomenon or anomalous case*: a situation where the phenomenon behaves differently.
- To bring in mathematics, use *quantification*: they connect the qualitative explanation to a mathematical relationship.
- To look ahead, use a *forward PE preview*: the next Performance Expectation (PE) of the Next Generation Science Standards (NGSS) in the disciplinary core idea (DCI) progression. The preview must be a conceptual element, not just vocabulary.
- To test the explanation, use *scientific argumentation*: students evaluate a competing explanation, find evidence to challenge their own claim, or write a rebuttal.
- To link to the wider world, use the *societal/ethical dimension*: students consider how the phenomenon connects to a real-world problem or decision.

One of the six is the minimum for a real extension under R7.